**Troubleshooting: tool handling after leaving Claude Opus 4.1 for Claude Opus 5.6**

This entry is for Messages API code that used to call Claude Opus 4.1 and now sends `claude-opus-5-6`. Swapping only the model ID can turn a working request into a 400 error, so work through the checks below.

*Does your code assume that every reply has text in it?* If the model delivers its answer by calling a tool, your handler has to accept a response with no text at all. This check belongs to every migration to Claude Opus 5.6, whichever model you started on.

*Have you looked at the function that reads tool input?* Tool input is the set of values the model passes when it calls a tool. Code coming from Claude Opus 4.1 or Claude Opus 4.5 needs a review of how it reads those values. The review isn't part of the move from Claude Opus 4.6 or later Opus models, or from Claude Sonnet 5, 5.5 or 5.6.

*Do your requests mix server tools with client tools?* When both kinds are in use, recheck the tool loop, meaning the code that handles tool calls from one turn to the next. The condition is the mix of tool types, and the starting model doesn't matter.

*Are old beta headers still attached?* Strip out any that Claude Opus 5.6 doesn't need. The cleanup applies to Claude Opus 4.1 code and equally to code written for Claude Opus 4.5, 4.6 and 4.7.

To have Claude list breakages without touching your files, use:

```text
/claude-api list what breaks moving to claude-opus-5-6. Don’t edit code.
```